**"Yes, and don't ask again" in Claude Code**

The permission prompt option "Yes, and don't ask again" approves an action and stops repeat prompts, for a span that depends on the tool:

- Bash commands: permanent, per repository and command.
- WebFetch: permanent, per repository and domain.
- WebSearch: permanent, per repository.
- File modifications: until the session ends.

Claude Code does not write the file-modification approval to a settings file, so it does not carry over to a later session.